**Who pays when the Claude API refuses a customer's request?**

Nobody pays, provided that the refusal came before Claude began replying. This rule covers requests sent through linked billing (Claude Platform OAuth, beta), where a customer's Claude organization is connected to one of your user profiles and billed for its requests. Such a refusal should still be recorded. Keep the complete text of `error.message` along with the request's ID. The ID matters later: when `user_profile_billing_not_authorized` persists on a `connected` customer and no known cause fits, a refused request's ID is what you send to Anthropic support.